Suppose an application shifts its cache marker to the newest message on every turn of a Claude API conversation. The earlier messages now differ slightly from how they were first sent, yet the thinking blocks replayed after them still verify. Preserved thinking relies on a prefix check that detects edits ahead of a thinking block, and that check disregards the presence and placement of `cache_control`, whether a marker is added, relocated or deleted, and wherever in the request it sits.